A freelance game developer often hits the 5-hour usage limit in the middle of a refactor in a Code session in Claude Desktop. He sets a phone alarm for the reset time so that he can come back and tell Claude to carry on.

The alarm duplicates something the app does. Claude Desktop v1.32352.0 (2026-08-17) changed auto-continue after the 5-hour usage limit to be on by default: sessions left open resume when the limit resets. All he has to do is leave the session open.

If he would rather decide for himself when work restarts, for instance to review a half-finished change first, he unchecks "Auto-continue when limits reset" in the limit banner. That choice turns auto-continue off for his account.